An administrator at an architecture firm decided to lift a folder restriction and deleted the only path left in the list. Soon afterward, designers reported that no folder was permitted at all.

That result matches a change in Claude Desktop v20.10192.0 (2026-12-29) for third-party (3P) deployments. In Setup and in the admin console, removing the last entry from `allowedWorkspaceFolders` or `allowedPluginMcpServers` made the list allow none. An emptied list was therefore the strictest state, not an open one. To allow all, the administrator had to pick Not set. The fix for the firm is to open `allowedWorkspaceFolders` and choose Not set, or to add back the folders that designers need. The same rule holds when clearing out `allowedPluginMcpServers`.